A `resource_link` item is a link to a resource that a tool MAY return in its result to provide additional context or data, under the Model Context Protocol (MCP) specification version 2026-07-28. It gives a URI that the client can fetch or subscribe to. A resource linked this way has no guarantee of appearing in the results of a `resources/list` request.

```json
{
  "type": "resource_link",
  "uri": "file:///project/src/main.rs",
  "name": "main.rs",
  "description": "Primary application entry point",
  "mimeType": "text/x-rust"
}
```